**Reading a transcript: three puzzling lines from an async tools session**

A developer inspects a session on the Claude Messages API with async tools, where slow calls are answered at once with `status: "running"` and finished later. Two calls were running: `scan_images` and `build_docs`. The log viewer summarizes it this way:

```text
[app]     late result for scan_images: 2 findings
[claude]  thinking block (empty), then a call to wait
[claude]  later text mentions a short label that matches no call id
```

**Line 1.** This is a result that the application sent. Had it been sent while the scan was still running, async tools would call it a progress update. Anthropic's thinking and model migration guidance has a heading "Progress updates between tool calls", but there the phrase means Claude's own notes, so it concerns line 2 and not line 1.

**Line 2.** Claude may have reported the findings here before waiting for `build_docs`. On some models, text ahead of any tool call, `wait` included, can come back as a `thinking` block, and at their default `thinking.display` the block has no content. An application that must show the report gives Claude a tool that sends the user a message, such as the sample `send_to_user` tool, which isn't specific to one model. That improves the chance of getting the report, though Claude can still write text and then call `wait`.

**Line 3.** The label can be the short reference that the API gives each async call through text that it adds to results. It can appear in Claude's responses or thinking, so users who read those can see it. A passage that repeats the reference is not proven to be a real result.